A construction-estimating assistant on Claude Opus 5.6 points Claude at a blueprint by web address. An architect uploads a revision at the same address, and the next turn returns a 400 error, although the developer's request history is identical to before.

The prefix check compares what precedes each returned thinking block (`system`, `tools`, and earlier messages) with what was recorded when Claude produced it. It usually looks at what the developer sent. For a file sent by URL, it compares the content the API fetched instead, so an unchanged link to a changed file counts as a change. On the Claude API, an MCP tool list is treated the same way: the fetched list is what gets compared, and code using the MCP connector must pin each server's tool list. For the blueprint, keep the original address serving the original file and introduce revisions in a new message.